After a long ferry crossing with no signal, a freelance developer opens his laptop and finds this line in his session: "Some output produced while you were disconnected may be missing here." He had left a very chatty build running on a Linux server.

The message belongs to Claude Desktop SSH remote sessions. While Claude Desktop is disconnected, the remote server on the host keeps the most recent output of each running Claude Code engine in a 16 MiB buffer. On a Linux or macOS host, if Claude Desktop stayed open, it rejoins the running engine when it reconnects. When it can't load the whole conversation, the session shows that line.

He had left the app open, so Claude Desktop rejoined his running engine, and the notice tells him that the conversation on screen may have a gap.